# File metadata in the Claude Compliance API

Files that appear in Claude chat messages have a record of their own in the Claude Compliance API. The Get file metadata endpoint returns that record:

```
GET /v1/compliance/apps/chats/files/{claude_file_id}
```

The call describes the file and does not transfer its content. Downloading the bytes is the job of the sibling `/content` endpoint, so a program that only needs a file's name, type or location can stop at the metadata call.

The one path parameter, `claude_file_id`, is a string holding a tagged ID, meaning an identifier with a prefix that shows its kind, as in `claude_file_abc123`. The endpoint is not limited to files found in chats. When a project's attachments endpoint returns a `project_file`, the id of that object goes into the same path.

The response has nine fields:

| Purpose | Fields |
|---|---|
| Identity | `id`, `filename`, `created_at` |
| Where the file is attached | `claude_chat_ids`, `message_ids` |
| The downloadable variant | `md5`, `mime_type`, `size_bytes` |
| Labels | `purview_sensitivity_labels` |

The two attachment fields are arrays of strings. `claude_chat_ids` names the chats that the file is attached to, and `message_ids` names the individual chat messages. Arrays are needed because a single file can be referenced by several messages, and those messages can belong to different chats. A response with one entry in each array is therefore only the simplest case, and a client should be ready to read more than one ID from either field.